`data-consolidate` is a skill in Anthropic's Claude for Manufacturing plugin that joins plant exports and connector data into one dataset. Its description lists five phrases that call for it: "pull the data together," "consolidate the exports," "build the dataset," "join production to the ERP," and "why don't these numbers match." It is also meant to be used before any reporting or quoting skill runs.